A chief medical officer is about to rely on a competitor review for a pipeline decision. First she wants to know what it missed: were all the main rivals researched, and did any search come up empty?

The asset-comps skill in Anthropic's anthropics/life-sciences repository records its own shortfalls. In `findings.json`, the Phase 2 research file, the `coverage` object counts level 1 and level 2 competitors researched against their totals and lists `gaps`:

```json
"coverage": {
  "level_1_researched": 5,
  "level_1_total": 5,
  "level_2_researched": 8,
  "level_2_total": 10,
  "gaps": ["drug X - missing efficacy data"]
},
```

In this example all five level 1 drugs were researched, but only eight of ten at level 2. She should also read `anomaly_flags`, which appears in both `findings.json` and the Phase 1 competitor list, `enumeration.json`. It records what failed or could not be found, and why it matters.